**Finding which agent version a deployment runs, and where**

To learn the exact agent version behind a Claude Managed Agents deployment, read `agent.version`, a number, together with the string `agent.id`; the reference is already resolved to a concrete version. To learn where the sessions run, read `environment_id`, the environment's ID. Both appear on each entry of `items` in the Anthropic Terraform provider's `anthropic_beta_deployments` data source.

```hcl
data "anthropic_beta_deployments" "all" {}

output "placement" {
  value = {
    for d in data.anthropic_beta_deployments.all.items : d.id => {
      agent_id       = d.agent.id
      agent_version  = d.agent.version
      environment_id = d.environment_id
    }
  }
}
```